# How to refresh a legal hold with the legal-hold skill

A refresh is a periodic reaffirmation of a legal hold, reminding custodians (the people told to preserve material) that the duty continues. In the litigation-legal plugin of Anthropic's claude-for-legal repository, the `legal-hold` skill handles it through `--refresh`.

1. **Know when it applies.** The skill drafts a refresh notice once `next_refresh < today`, or whenever you invoke it by hand. Six months is the default interval, and each matter can set its own.
2. **Report scope changes.** List what has shifted since the previous refresh: topics that surfaced in discovery, new custodians, new systems.
3. **Update the custodian list.** Name anyone to add or remove, and supply the re-confirmation language.
4. **Act on departures.** If someone has left the company since the last refresh, the skill raises a preservation action item and gives it its own entry in `history.md`. A notice to the individual is not enough, because that person's files and email archive have to be preserved by IT.
5. **Review the notice.** It resembles the original but begins "This is a reaffirmation of the legal hold originally issued [date]." It sets out the current scope, amended where needed, and asks custodians to acknowledge again.
6. **Check what is written.** The notice is saved as `legal-hold-v[N].docx`, taking the next version number. A `history.md` entry is added, and `_log.yaml` receives new `last_refresh` and `next_refresh` values, plus a revised `custodians` list if it changed.